**Blank spots in a family tree**

Old parish records often omit a birthplace, so a genealogy site lets that field be empty. Its developer copied the person schema from the site's OpenAPI file, pointed the request at Claude Opus 5.6 and got a 400.

The copied schema marks the field with `nullable`, which belongs to OpenAPI and isn't part of JSON Schema. With structured outputs, the Claude API feature that holds responses and tool inputs to a schema, Claude Opus 5.6 and Claude Sonnet 5.6 return a 400 for it. A plain field lists `null` among its types instead:

```json
"birthplace": {"type": ["string", "null"]}
```

A field that uses `enum`, `const` or `allOf` takes a different form, with `anyOf` and a `{"type": "null"}` branch:

```json
"record_kind": {
  "anyOf": [
    {"type": "string", "enum": ["baptism", "marriage", "burial"]},
    {"type": "null"}
  ]
}
```